A server that answers 200 while the Claude Office add-in receives nothing, with no explanation in the add-in's logs, is showing what the claude-for-msft-365-install bootstrap guide ranks as the most common cause of "it's not working". The browser inside the Office taskpane has blocked the response. It does this for `bootstrap_url`, any `mcp_servers[].url` and any `skills[].url` whose response lacks the following CORS header:

```
Access-Control-Allow-Origin: https://pivot.claude.ai
```